For a sailing club's trip planner, a developer wrote a Bash script in which Claude can call a weather lookup that the script carries out. The script sends a request with cURL, runs the lookup when Claude asks for it, sends the result back and repeats. To decide whether to go around again, it searches the reply text for phrases such as "let me check", which is unreliable.

This pattern is a tool-use loop, and the field to check in it is `stop_reason`. It sits at the top level of a Claude Messages API response, outside the `content` array. With the JSON response stored in a shell variable named `response`, the JSON tool `jq` reads it:

```bash
stop_reason=$(echo "$response" | jq -r '.stop_reason')
```

The `-r` flag strips the JSON quotes, so the variable holds a bare value. The loop branches on `$stop_reason` in place of the phrase search.